**DPA and SCCs in Anthropic's commercial terms**

DPA is short for Data Processing Addendum, and SCCs is short for Standard Contractual Clauses. The two abbreviations appear together because Anthropic's DPA comes with SCCs. For Anthropic's commercial products, including Claude for Work and the Claude API, this DPA with its SCCs is automatically incorporated into Anthropic's Commercial Terms of Service, and accepting those terms also means accepting the DPA.